**Q: Registering our own bucket through the Admin API so we can offer EFS. Which user profile ID goes in, and should I attach our key straight away?**

Send no user profile ID when you register the bucket. This is step 3 of setting up to offer Enterprise Frontier Safeguards (EFS) on Claude Platform, where your company connects its own bucket by following the Admin API steps for customer-owned storage. If you use a customer-managed key, create it and validate it, then stop before the attach step. Attaching a customer-managed key is permanent. Without a key, that part doesn't apply, since keys are optional.